A data scientist copied an MCP client script from a colleague months ago and has never opened the Python SDK's API reference. If a feature the script uses is being retired, how would she ever hear of it?

SEP-2596 (created 2026-04-17, Final) has a provision for people like her. Once the Model Context Protocol revision deprecating a feature is released as Current, Tier 1 SDKs (per SEP-1730) SHOULD emit a runtime warning whenever that feature is exercised. They use the language's idiomatic mechanism, for example `DeprecationWarning` in Python, `process.emitWarning` in Node.js, or a configurable logger. Such a warning reaches developers who skip the API docs, and it gives conformance tests something observable to assert against.

This is a SHOULD, whereas marking the API deprecated is a MUST. If her SDK is Tier 1, watching the script's warnings is worthwhile.